League is a medium-sized healthcare company based in North America. It has spent almost 12 years building software for health plans and providers. Anthropic's customer Q&A with League, titled "How League went all in on Claude in a regulated industry," reports that roughly 98% of the company's code is AI-authored. The Q&A notes that League works in an industry where new tools typically wait weeks to get off the ground.